Refund emails for a cancelled concert were halfway out when an events company took its backup, and they finished going out later. The job was a dynamic workflow run in self-hosted Claude Managed Agents, and the team now has to restore that backup without sending the messages a second time.

After a restore, the server picks up every dynamic workflow run that was still open at backup time, which means a run can perform its actions again. End each run that should not continue before the server starts. The `cma-server sched` command lists and ends runs while no server is running, and the documentation shipped in the new release's archive shows how to use it. This step applies to backups taken on 0.20.0 or later and is skipped for earlier ones.